The Mythos class from Anthropic ships in two packages of the same underlying model, as the company described on July 24, 2026. Claude Mythos is for trusted organizations handling dual-use cybersecurity and biology work, and it is only available to organizations under Project Glasswing. Claude Fable is packaged with additional safeguards that make the model safe for use by the general public. Anthropic says both packages require limited data retention so they can be used safely.